`/insights` in Claude Code writes its newest report to `~/.claude/usage-data/report.html`. Each run also leaves a timestamped copy in that same directory, which keeps earlier reports from being overwritten. The copies don't last indefinitely: at startup, Claude Code removes files older than the `cleanupPeriodDays` setting, 30 days by default, on the same schedule it uses for the rest of your session data.